Engineers at Cognition learned to ignore earlier models during incident triage. Those models skimmed the logs rather than hunting for the line that mattered, were trained to give an answer no matter what, and would, as Cognition's Silas Alberti put it, "confidently claim the first plausible thing they discover and then stop." Alberti said trust is rebuilt when a model finds the root cause and admits what it doesn't know, behavior Cognition saw from Claude Fable 5.